After shipping a "trim silence" function in a podcast editing app, its developer checked the logs and found that Claude had not invoked it once, even when users asked to cut dead air. The function was listed among the tools in every Claude API request.

When Claude never calls a tool that you defined, there are two likely causes: a tool name collision, or a schema (the description of the tool's inputs) that is overly generic. First, check the whole tool list for duplicate names. In this app, both the trimming tool and an older volume tool might be named `edit_audio`. Second, add `input_examples` to the tool's definition, so that sample inputs make the intended use concrete. An example that names an episode and a silence length shows what the trimming tool is for.